A product manager tries a demo assistant running on Modal and decides its instructions need rewording. Her concern is that rerunning the setup will leave the team with a second, duplicate assistant alongside the first.

That does not happen in the webhook-demo of the `anthropics/claude-quickstarts` repository. The agent lives in `agents/webhook-demo.md`, where the frontmatter holds its configuration and the prose is its system prompt. To change it, she or a developer edits that file and, from the `webhook-demo/` directory, runs the same `ant` CLI command used at setup:

```sh
ant apply .
```

This publishes a new version of the same agent. The reason is the lockfile `claude-lock.json`, written the first time the command ran, which remembers which resources the agent and environment files became.